**Q: My hunch is that some workarounds we'd build for an analytics agent's weak spots will be pointless once models get better. Does Anthropic's data team see it that way?**

Yes, with a caveat about risk. Writing in June 2026 about self-service analytics with Claude, Anthropic's data team noted that AI models are progressing at a rapid pace. It said it often sees companies build a significant amount of infrastructure to account for current model shortfalls that become moot once those models improve. In the team's view, knowing where models fall short and waiting for model improvements to fill the gap has significantly less overhead. That route may not fit a company's risk tolerance, though, so the team suggests asking how important a correct answer is today versus in the future.